# How to Keep the privacy-legal Currency Watch Current

The file `references/currency-watch.md` in the privacy-legal plugin of Anthropic's claude-for-legal repository describes itself as something that goes stale, and asks to be updated when drift is noticed. These steps use its entries on US state laws and DSAR (data subject access request) deadlines.

1. **Read the date at the top.** It stood at 2026-05-10 as of May 2026. If it is more than 90 days old, treat the file as stale and verify each entry before relying on it. The stated reasoning is that an outdated watch list does more harm than having none, because it appears current while being wrong.

2. **Compare the state list with the IAPP state law tracker.** As of May 2026 the file named 20 states with comprehensive privacy laws in force or imminent: CA (CCPA/CPRA), VA, CO, CT, UT, IA, IN, TN, MT, OR, TX, FL, DE, NH, NJ, KY, MD, MN, NE and RI. The map grows every year, and the tracker is the named place to find current effective dates and the latest additions.

3. **Recheck the DSAR windows.** The file gives 45 days plus a 45-day extension with notice under CCPA, and 1 month plus a 2-month extension under GDPR. Timelines in other states vary, so each state's window needs its own verification, and the plugin's defaults may lag for the newest states.

4. **Change the last-verified date.** Any update to any entry should be accompanied by an update to the date at the top.